Replaying after `pause_turn` comes with one requirement: the paused response belongs in the conversation you resend. On a Claude message thread (beta, header `message-threads-2026-08-12`), a server-stored Messages API conversation, a paused turn is normally resumed by a continue request with `"messages": []`. Threads are best-effort, so that request can return a 404. In that case, take your own copy of the full conversation, paused response included, and send it in a new request with `"thread": {"type": "create"}`.